**Q: I kick off long refactors in Claude Code and then go read email. Will it tell me when it's done, or do I have to keep checking the window?**

You don't have to keep checking. Claude Code fires a notification event in two situations: when Claude finishes a task, and when it pauses to ask for a permission. In both cases the event fires when you appear to be away from the terminal. Whether you notice it depends on how the event is surfaced. It can become a desktop notification or a terminal bell, and either one lets you switch to other work while the long task runs. What you get by default depends on your terminal application, so if nothing happens, look at the `preferredNotifChannel` setting or add a Notification hook.